Marisol paints book covers for a living. Her agent keeps asking whether she "uses AI yet", and she has no answer beyond a vague unease. She doesn't want a tutorial on prompts. She wants a way to think the question through without losing the thing that makes a cover recognizably hers.

The Claude Academy course "AI Fluency for creative work" is built for this. It helps creative professionals develop AI fluency, which the course treats as working with AI systems effectively, efficiently, ethically and safely. Its goal is that a creator's choices about AI come from analysis and intention, and that those choices protect what makes the work their own. Marisol would work through the lessons with her cover practice in mind and reach reasoned decisions about whether AI belongs in it, and where.